The edit type `BetaClearToolUses20250919EditParam` belongs to context editing, a beta feature of the Claude API, and its job is clearing old tool results. In the Anthropic Go SDK it is enabled by the beta `anthropic.AnthropicBetaContextManagement2025_06_27`, not by the compaction beta `compact-2026-01-12`. Its configuration goes in the fields `Trigger`, `Keep` and `ClearAtLeast`.

```go
Betas: []anthropic.AnthropicBeta{anthropic.AnthropicBetaContextManagement2025_06_27},
ContextManagement: anthropic.BetaContextManagementConfigParam{
    Edits: []anthropic.BetaContextManagementConfigEditUnionParam{
        {OfClearToolUses20250919: &anthropic.BetaClearToolUses20250919EditParam{
            Trigger:      anthropic.BetaClearToolUses20250919EditTriggerUnionParam{OfInputTokens: &anthropic.BetaInputTokensTriggerParam{Value: 30000}},
            Keep:         anthropic.BetaToolUsesKeepParam{Value: 3},
            ClearAtLeast: anthropic.BetaInputTokensClearAtLeastParam{Value: 5000},
        }},
    },
},
```